**Q: I assumed a dropdown was the cleanest way to save space in my MCP App for Claude. Any reason not to use one?**

Yes, there are two. Dropdowns, context menus, and popover panels can get clipped by the boundaries of the container that holds your app, and they can create z-index conflicts with the host UI, where your layer and Claude's interface compete over which sits on top. For those reasons, Anthropic's design guidelines for MCP Apps (interactive interfaces shown within a Claude conversation) list menus and popovers among the patterns to avoid. Prefer controls that stay visible: segmented buttons, toggles, or inline options. A choice that you planned as a dropdown can be shown as a segmented button row instead.